**Which field flags an oversized transcript page?**

*Question:* My Compliance API error handler switches on status plus `error.type`. Is that enough to catch the case where a session transcript page is too big, and does it apply to cloud sessions too?

*Answer:* It isn't enough, because this error shares the 400 status and `invalid_request_error` type with the other bad-request errors. Check `error.details.error_code` for `transcript_page_read_limit_exceeded`, and avoid matching the message text, which might be reworded.

```python
details = body["error"].get("details") or {}
too_large = details.get("error_code") == "transcript_page_read_limit_exceeded"
```

Only `GET /v1/compliance/apps/sessions/local/{session_id}/messages` in the Claude Compliance API returns it, for a page of a very large local session (one that runs on a user's machine). The remote (cloud) session messages endpoint does not.